**My service already has an Anthropic SDK installed for Claude in Amazon Bedrock, from a while back. What do I add for Claude Managed Agents? Also, one of our tools can't use an SDK at all.**

There is no extra package to add. The packages that you install for Claude in Amazon Bedrock also contain the client for the Claude Managed Agents beta on Amazon Bedrock. Upgrade your existing install with your package manager so that you have the latest version. On a fresh machine, install the latest SDK version with the same commands used for Claude in Amazon Bedrock.

For the tool that can't use an SDK, call the REST API directly. AWS's guide to Claude Managed Agents links to the REST API reference to follow.